`it cannot be resumed or re-entered` in a Claude Code worktree message means that nothing in the session vouches for the worktree from the place where you launched Claude Code. A worktree is the separate git checkout a session works in. The fix is to recreate it; the old directory and its work remain on disk for manual recovery. When the worktree has a parent checkout, resuming from that parent checkout works as well.